**Checking the Claude Desktop signing key gives me `Permission denied`. I figure that's harmless, since I run apt with sudo anyway?**

It isn't harmless, because apt reads the key as a non-root user. `Permission denied` from `gpg --show-keys` means your system saved Anthropic's signing key so that only root can read it. Left that way, `apt update` would fail with `is not signed` once you've registered the repository for the Claude desktop app on Linux (beta). Make the key readable by all users, then rerun the check:

```bash
sudo chmod a+r /usr/share/keyrings/claude-desktop-archive-keyring.asc
gpg --show-keys /usr/share/keyrings/claude-desktop-archive-keyring.asc
```

The second command should now print `31DDDE24DDFAB679F42D7BD2BAA929FF1A7ECACE` as its only fingerprint.